To debug permission problems, a developer at a concert ticketing firm keeps a spreadsheet of which credential may do what, and it is always out of date. The Compliance API's own error text makes the spreadsheet unnecessary for this purpose.

When the key in `x-api-key` is valid but lacks a scope (a named permission) that the endpoint accepts, the response is 403 Forbidden with `error.type` set to `permission_error`:

```text
Missing required scopes. Got: ['read:compliance_user_data'] Needed one of: ['read:compliance_activities', 'read:org_audit']
```

`Got:` lists the scopes that the key carries. `Needed one of:` appears on a read endpoint, which accepts any single scope in the list. `Needed:` appears on a delete endpoint, which requires that scope. Logging the message lets the developer check scopes without opening the Claude Console or claude.ai. Program logic should still match on the status code and `error.type`, since messages might be reworded.